`channelId`, as the social-content-engine skill in Anthropic's Small Business plugin describes it, is the HubSpot Social account ID that a staged post is sent with. It is not the name of the platform. To find it, Claude retrieves the connected accounts:

```
GET /marketing/v3/social/channels
```

Claude then matches the account by `type`, which is one of `INSTAGRAM`, `FACEBOOK`, `TWITTER` or `LINKEDIN`, and uses that account's `id` field.